**What a result shows after a fast mode rate limit**

After a session hits a fast mode rate limit, Claude Code enters a cooldown and re-enables fast mode when that cooldown runs out. An app on the TypeScript Agent SDK won't find a code in `fast_mode_disabled_reason` during this time. The signal is the value `"cooldown"`, which sits alongside `"on"` and `"off"` as the possible values of `fast_mode_state` on `SDKResultMessage`.

```typescript
if (message.type === "result" && message.fast_mode_state === "cooldown") {
  console.log("Fast mode returns when the cooldown expires");
}
```